**Ending a live translation in Claude**

*I thought I could switch to my maps app for a moment, or lock the screen, and Claude would keep translating in the background. Will it?*

It won't. Leaving the Claude app ends the live translation conversation, and so does locking your phone. Keep Claude open and the phone unlocked for as long as you want it to interpret between you and the other person.

When you are ready to finish on purpose, tap the close button. All three actions (close button, leaving the app, locking the phone) end the conversation. Live translation is in beta on Pro, Max, and Ultra plans, in Claude for iOS (iPhone only) and Claude for Android.